A failed prefix check is what awaits the thinking in kept turns, on Claude models with preserved thinking, when an application condenses its history in its own code and sends the summary as a message of its own. This approach, running your own summarizer, is the one to choose under two conditions together: the summarizer already exists, and the summary replaces the entire history. Server-side compaction on the Claude API, in beta, is the alternative.